**Troubleshooting the Claude API citations feature**

Citations is the feature that returns document passages supporting Claude's claims. These entries cover common surprises.

*Only some documents in my request have citations turned on.* That combination is not allowed. Set `citations.enabled=true` on each document, because enabled and non-enabled documents cannot share a request.

*A chart in my PDF is never cited.* This is expected. Citations apply to text, and images, including those inside PDFs, cannot be cited. For a PDF, the citable material comes from text the API extracts.

*My links are off by one.* Check the index base for the document type. PDF citations report a range of page numbers starting from 1. Plain text citations report a range of character indices starting from 0. Custom content citations report a range of content block indices, also starting from 0, into the content list you originally provided.

*The citation opens the wrong file.* Each citation names its source with a document index. That index starts at 0 and refers to the list of all documents in the original request, so index 1 means the second document you sent.

*Citations split my bullet points or transcript lines awkwardly.* Plain text and PDF documents are chunked into sentences automatically. When you need finer control over the citable units, as with bullets or transcripts, send the material as a custom content document, which is built from content blocks you define.